A dance academy's developer is building a verdict log in Python that shows who made each Claude request. The draft reads properties from `actor` and from each label without checking what kind of object arrived.

In Inference hooks, available only to Claude Enterprise organizations, frames sent to the AI security server carry `actor`, a union discriminated on `type`. Only `"user"` is sent today. New kinds may appear, the server must ignore them, and a future kind guarantees only that `type` is present. A label of unrecognized `type` comes with the same single guarantee.

```python
actor = frame["actor"]
if actor["type"] == "user":
    log_user(actor)   # the academy's own helper
# any other kind: read nothing beyond "type", keep evaluating
```

The label loop needs the same branch. In both cases the request is still evaluated and never rejected for the unfamiliar type.